Priya maintains a large monorepo and spends long Claude Code sessions answering the same permission questions. She approves some kinds of tool call every time and refuses others every time, following rules she could easily write down as logic.

Claude Code's `PermissionRequest` hook fits her case. A hook is custom logic attached to a Claude Code event, and this one, added in Claude Code 2.0.45 (November 18, 2025), automatically approves or denies tool permission requests. Priya puts her rules in a `PermissionRequest` hook so that they answer the requests in her place. Version 2.0.54 (November 26, 2025) also enabled these hooks to process "always allow" suggestions and apply permission updates.

The 2.0.45 release added support for Microsoft Foundry as well. To see which version she has installed, Priya runs:

```
claude --version
```